**The `x-amz-security-token` header**

`x-amz-security-token` carries the AWS session token in the curl example that creates a Claude Managed Agents session (beta, POST `/v1/sessions`) on Claude Platform on AWS. Its value comes from the variable `$AWS_SESSION_TOKEN`. The header travels alongside the access key ID and secret access key, which curl receives through `--user` for SigV4 signing.

```bash
--user "$AWS_ACCESS_KEY_ID:$AWS_SECRET_ACCESS_KEY" \
-H "x-amz-security-token: $AWS_SESSION_TOKEN"
```